# Troubleshooting: an MCP App's embedded websites or entry points are unavailable on a Claude directory connector

**Symptom.** You published an MCP (Model Context Protocol) connector in the Claude connector directory. Its tools respond normally, but the embedded websites or entry points of its MCP App are not available.

**First check.** Look at the label on the listing. Directory connectors carry one of two labels, Community or Verified, and Community is what a submission gets by default.

**Likely cause.** A directory connector needs a Verified listing before its MCP App's embedded websites and entry points become available. A Community listing does not include them.

**Why the tools still work.** Community and Verified are labels displayed to users as a sign of quality, and Claude runs a connector's tools in the same way under both. Working tools alongside missing embedded websites or entry points is therefore the expected state for a Community listing. The reverse also helps with diagnosis: when a tool itself fails, the label is not the explanation.

**How a listing becomes Verified.** Anthropic may move a listing up to Verified review when it is flagged as highly useful to Claude users. The assessment behind that escalation is automatic, and escalation is a possibility for a listing, not a promised step.

**Where to watch for changes.** Once a connector has been submitted, its author can follow the review status and read reviewer feedback by managing the directory listing. Check there to learn where your connector stands.